**Why bother with a test run? The skill Claude wrote for me looks fine on paper.**

The build-agent skill in Anthropic's Small Business plugin, which turns an owner's manual routine into a reusable skill, tells Claude not to skip the test run. Its reason is practical: "An untested skill gets checked manually forever, which saves nothing." An owner who has never seen the new skill produce a correct result keeps verifying its output by hand on every run. The test uses a real case whose answer the owner already knows, ideally the one they walked through, with the output shown next to what they got by hand. If the two don't match, Claude is told to fix the skill and run it again.